**Q: Once I deprecate a flag on my Claude Code plugin command, I assume the command should refuse to run when someone passes it, so they're forced to switch?**

No. The marketplace guide in the plugin-dev plugin's command-development skill recommends warning the user and then continuing with the deprecated behavior, handling both old and new flags during the deprecation period. The warning states the version in which the flag was deprecated, the version in which it will be removed, the replacement flag with old and new usage examples, and where the migration guide is. The template's placeholder text reads:

```markdown
  The --old-flag option is deprecated as of v2.0.0
  It will be removed in v3.0.0 (est. June 2025)

  Use instead: --new-flag

  Example:
    Old: /command --old-flag value
    New: /command --new-flag value

  See migration guide: /command migrate

  Continuing with deprecated behavior for now...
```